**Q: Can I get Claude for Outlook activity into our SIEM? We're on the Team plan.**

Not on Team. Observability and audit export for Claude for Outlook are not available on Pro, Max, or Team plans.

Enterprise organizations do have a route. They can send audit telemetry from Claude for Outlook to their own OpenTelemetry collector, a service the organization runs to receive telemetry data. That collector is the integration point for a SIEM (security information and event management system) or an observability platform. The add-in itself is generally available on Pro, Max, Team, and Enterprise plans, but among those plans only Enterprise can configure this custom collector.